**Pausing after the archive step in a tunnel compromise**

Archiving a compromised MCP tunnel in Claude Enterprise doesn't always lead straight to the next step. A possibly exposed cluster or host, combined with a tunnel page that displayed a **Beta token** or "Use connect tokens for this tunnel," requires a pause. So does an Owner's account that might be compromised as well, and that account is secured before anything is checked. The pause is for checking each tunnel. For releases earlier than 3.0.0, the check is requested from the Anthropic account team, and certificates stay unrevoked until then.